**Claude Opus 5.6 and Sonnet 5.6: the narrowest readership**

Under preserved thinking, Claude Opus 5.6 is the sole reader of its own thinking blocks. Claude Sonnet 5.6 blocks have two readers: Sonnet 5.6 itself and Opus 5.6. Neither model's blocks can be used by Claude Fable or Claude Mythos models, so moving a conversation there drops that reasoning for the request. Keep sending the whole history anyway, because the original model reads its blocks again when you switch back.